**Q: I want a teammate to try the Linked billing flow end to end before launch. Anything I need to do first?**

Make sure your teammate is on the app's **Test users** list. Every new Linked billing app begins in testing, and it stays there until it goes live. During that time, the only people who can link it are those on that list, so anyone else, including real customers, has to wait until the app is live.

Linked billing is the Claude API beta that lets customers pay for your product's Claude usage through their own Claude organizations. The app is the OAuth registration that you create for your product in the Claude Console.